"Setup failed" is all that the log shows. A TypeScript developer at an online chess academy wrote a catch block that swaps every error for that phrase, and now can't tell why the API turned down a call that links the academy's Google Cloud bucket to Claude.

The call belongs to customer-owned storage, part of the Enterprise Frontier Safeguards (EFS) beta on Claude Platform, which keeps a workspace's Sealed Safety Data in your own bucket. When the API refuses one of these Admin API requests, the Anthropic TypeScript SDK call fails with an error whose text contains the entire response body. The developer should log that text and read `error.details.error_code` in it.

The Python, C#, Go, Java, PHP, and Ruby SDKs behave the same. Rust is the exception: its error text lacks the body, so Rust code calls `error_code()` on the API error instead.